Before every release at a travel-booking company, reviews get rushed. The team lead, Ahmed, keeps finding subtle bugs in production that a tired reviewer missed under deadline.

Anthropic's article on the key benefits of agentic coding acknowledges that code quality often degrades under deadline pressure and that review depends on reviewer expertise and available time. It says agentic systems, AI agents such as Claude Code, approach quality systematically by analyzing every change against established patterns and best practices. The issues it says they identify include race conditions in concurrent code, memory leaks in long-running processes, security vulnerabilities in input handling, and N+1 query patterns that degrade database performance. The article also says agents keep code style consistent across a team, implement security best practices automatically, and document code as they write.